A game studio's lore-keeping agent needs the backstory of hundreds of characters. The developer's plan is to dump the whole world bible, about 400 kB of text, into one saved document that the agent consults in every session.

That file is too large for a Claude Managed Agents memory store, the beta feature that persists text documents across sessions. A single document, called a memory, is capped at 100 kB, roughly 25k tokens. The count limit is far roomier: one store holds up to 10,000 memories.

The recommended structure is many small, focused files in place of a few large ones. The studio can give each character or region its own memory, with paths like `/characters/mira.md` and `/regions/north.md`. Several hundred such files stay well below 10,000, and each can grow separately up to its 100 kB cap.